Dmitri runs test automation for a software vendor. His nightly job should register a throwaway Zoom app and remove it afterward. He searches for a delete permission for apps and finds none.

In the Zoom Marketplace App API, deleting an app is listed under write scopes. `granular-scopes.md`, the reference in the Zoom plugin for Claude from Anthropic's knowledge-work-plugins repository, pairs each endpoint with OAuth scopes, the permission strings an app needs. For deleting an app it gives `marketplace:write:app` or `marketplace:write:app:admin`, with no delete scope.

Creating apps is listed with three scopes: `marketplace:write:app`, `marketplace:write:app:admin` and `marketplace:write:app:master`. The first two appear for both creating and deleting, which suits Dmitri's job, while the `:master` form appears for creating but not for deleting. Enabling or disabling a user's app subscription is listed only with `marketplace:write:app:admin`.